A transit agency's rider-help bot is written in Go. It uses Claude Haiku 5.5 for everyday questions and Claude Opus 5 for complex itineraries, and both paths send `thinking: {"type": "disabled"}`. A new feature that turns effort up when a rider misses a connection draws a 400 error from both models.

That feature relies on per-message effort: an empty `system` message with a level in `output_config.effort`, in beta on the Claude API under the `mid-conversation-output-config-2026-07-01` header. Claude Opus 5 and Claude Haiku 5.5 refuse such a change while thinking is set to `disabled`, and the error states that effort cannot change when thinking is disabled.

The bot can send `thinking: {"type": "adaptive"}` instead, or omit the thinking field entirely. In the Go SDK, as in C#, that field is named `Thinking`.